The top-level `determination` in a response file judges an entire Safety Case, the set of messages that Anthropic asks your team to investigate in Enterprise Frontier Safeguards (beta). It takes one of two values, and each sets a rule for `policy_categories`. With `violation`, list between one and four categories that your team confirmed, each only once:

```json
"determination": "violation",
"policy_categories": ["cyber"]
```

With `no_violation`, the file carries no categories, so either drop `policy_categories` or send it as an empty list.